**Getting Claude Docs and Sheets out before you migrate**

An event planner, Gus, keeps his run-of-show document in Claude Docs and his vendor list in Claude Sheets, both in a personal Claude account. His company has invited him to its Claude Enterprise organization, and he'd like to move over without losing next month's conference plan.

Claude Docs and Claude Sheets don't move when a personal account migrates to a Team or Enterprise organization. After the move, the personal account closes and can't be opened or exported from, so there is no later chance to fetch them.

Gus should export every doc and sheet he wants to keep while still in his personal account. A doc can be exported as Word, PDF, Markdown, or Google Docs, so he can pick the format that suits how he'll use the plan. With those exports saved, he can start the move.